Marcus, a real estate agent, noticed that Claude moved several Google Drive files and sent a follow-up email without stopping to check with him. The explanation is the mode he was in. In Auto mode, actions through Claude's Google Workspace connectors (Gmail, Google Calendar, and Google Drive) can run without asking the user. Claude stops to ask only when an automated check flags an action as risky or when the organization requires approval. That check is not a guarantee, because it can miss risky actions. Since Marcus wants to see each client email before it leaves his account, he should switch to Manual, the setting for people who want to approve actions themselves.